# A mentoring conversation about a Claude Opus 4.6 incident-history agent

**Junior engineer:** My agent on Claude Opus 4.6 digs through years of outage reports and our repository to find recurring causes. What should the prompt say?

**Senior engineer:** Anthropic lists three research practices for Claude's latest models, which handle multi-source finding and synthesis effectively. Spell out what counts as a successful answer. Request verification across more than one source. And when the task is complex, as yours is, impose a structured approach.

**Junior:** What does the structure consist of?

**Senior:** Anthropic's sample prompt asks Claude to search in an organized way and break the task down systematically. As evidence arrives, Claude develops several competing hypotheses. It records confidence levels in progress notes, which improves calibration, and it regularly critiques its own approach and plan. It also maintains a hypothesis tree or research notes file, so information persists and stays transparent. That helps Claude cover a large corpus methodically.

**Junior:** I also gave it subagent tools, for handing work to specialized agents. It launches them just to find where a function is called.

**Senior:** That's a known tendency. Claude Opus 4.6 leans heavily on subagents and might spawn them for code exploration where grep alone is faster and enough. Tell it explicitly when they're warranted. Anthropic's sample says:

```text
Use subagents when tasks can run in parallel, require isolated context, or involve
independent workstreams that don't need to share state. For simple tasks, sequential
operations, single-file edits, or tasks where you need to maintain context across steps,
work directly rather than delegating.
```

**Junior:** So independent batches of reports can go out in parallel, and a lookup stays with the main agent.

**Senior:** Yes, that follows the prompt's wording.